# Listing federation issuers in the Claude API

The beta organization part of the Claude API reference includes an operation called List Federation Issuers. It is a `GET` request to `/v1/organizations/federation_issuers`, and it reports the federation issuers that belong to your organization.

Access is restricted to one kind of credential. The caller must present an OAuth access token that carries the `org:admin` scope. Such a token comes from one of two places: the command `ant auth login --scope org:admin`, or a workload identity federation (WIF) rule. An Admin API key does not work for this endpoint.

A successful response is an object with two members. The first, `data`, is an array whose elements are `BetaFederationIssuer` objects. The second, `next_page`, is either a string or null. A string is an opaque cursor for the following page, and null means that no results remain.

The documented sample response gives a picture of one issuer. Its `type` is `"federation_issuer"`, and its `id` starts with the prefix `fdis_`, as in `fdis_01SDCCSbTxrXDpWc1phhtcfK`. The sample issuer has the `name` `github-actions` and the `issuer_url` `https://token.actions.githubusercontent.com`. Next to those values the object holds `jwks`, `check_jti`, `max_jwt_lifetime_seconds`, `jwks_polling_disabled_at` and `poll_status`. Of these, `jwks` and `poll_status` are nested objects, `check_jti` appears as the boolean `true`, `max_jwt_lifetime_seconds` appears as a number, and `jwks_polling_disabled_at` appears as a timestamp.

These field names are taken from the sample response, so they show what one example issuer looks like when the endpoint answers with status 200.